**Why a tool-enabled response has more than one block**

Code written for simple text-only responses from the Claude API deals with one text block per reply. That shape changes once tools (functions that Claude can call) are offered and Claude decides to use one. The assistant message then has to convey text as well as information about the tool call, so its `content` list comes back with multiple blocks in it. A reply of this kind is called a multi-block message, and applications that use Claude's tools need to handle it.